**Two commands and two files in the litigation-legal plugin**

Configuring the litigation-legal plugin in Anthropic's claude-for-legal repository involves two pairs that are easy to confuse.

*The commands.* `/litigation-legal:cold-start-interview` is the setup step. `/litigation-legal:customize` comes afterward and alters one thing in a profile that is already there, with no full rerun of the interview and no manual YAML edits. A user who says "update my profile", "edit my config", "change my [thing]" or simply "customize" is asking for the second command, and can pass it a section name or a plain description of the change. Order matters: if the plugin config is absent or has leftover `[PLACEHOLDER]` values, customize directs the user to run the cold-start interview first.

*The files.* Customize begins by having Claude read both.

| | Plugin config | Company profile |
|---|---|---|
| Path | `~/.claude/plugins/config/claude-for-legal/litigation-legal/CLAUDE.md` | `~/.claude/plugins/config/claude-for-legal/company-profile.md` |
| Position | Inside the plugin's directory | One level up |
| Reach | The litigation-legal plugin | Shared by all 12 plugins |

Edits to company name, industry, jurisdictions, practice setting or stage go to the company profile, and Claude adds a note that all 12 plugins are affected.

Other groups describe how the litigation practice runs. People lists matter leads, the in-house team, outside counsel (OC) sorted by matter type, and the escalation chain. Workflow sets matter workspaces, the portfolio log, and two cadences, one for OC status and one for legal hold refresh. Integrations tracks the status of document storage, e-filing, calendar and Slack, together with fallbacks. A new escalation contact is therefore a people change, while a new jurisdiction is a shared-profile change.